**Q: Posting `plugin_ids` to a Claude Tag Bundle overwrites the list rather than appending. Right?**

Right. In the Claude Tag beta API, Update Bundle Plugins replaces the whole list of Plugins that a Bundle (a set of grants attached to Slack channels or workspaces) holds. Null or an empty list clears it, and leaving `plugin_ids` out changes nothing. A `GET` on the same path, Get Bundle Plugins, returns the identifiers currently held, so to add a Plugin you send those identifiers plus the new one.

Each Plugin the update adds must be available to the organization. One the Bundle already holds can always be kept. This request clears all Plugins:

```
POST /v1/organizations/claude_tag/bundles/{bundle_id}/plugins

{"plugin_ids": []}
```